# Advisor Questions About Schwab Data in Claude for Financial Advisors

These answers reflect the Schwab read rules in Anthropic's Claude for Financial Advisors plugin, which direct how Claude handles data from the custodian Schwab.

**Can Claude tell me what an alert says?**
Yes, when you ask. The rules have Claude tell you beforehand that reading the alert marks it as viewed. The tool involved, `schwab-as-list-alert-details`, marks every alert it returns as viewed in your Schwab alert inbox, in your name. All Schwab tools read, and this is the one that also changes something, so it is never used to fill a field.

**Why is my client's phone number missing from a document?**
Contact details are left out of all fields and documents unless you request them. Schwab supplies full email addresses, phone numbers and mailing addresses through account profiles, document preferences and the status feed. If you ask what Schwab has on file for a client, Claude is to give you what Schwab returned.

**Why are gains marked not available when positions loaded?**
Your login may not be entitled to cost-basis data. In that case the unrealized gain, tax lot, realized gain and cost-basis preference tools can answer `401 Unauthorized`. Claude quotes that error and marks the gain, lot, holding-period and cost-basis fields as not available. Working out a gain, cost or holding period from transactions or positions is forbidden.

**How should I read the values?**
They are carried in Schwab's own form, with the meaning stated. Amounts are numbers, and the day change is text like `+$8.84(0.77%)`. Parentheses around an unsigned amount indicate a loss or negative amount, which is marked as a loss. A day count as holding period means short-term, and long-term lots carry a label.